**Preflight check for URL-hosted images via Claude token counting: does `oversized_image` get evaluated there?**

Not for URLs. The Token counting endpoint does respect the `transformations` field: give it an embedded base64 image with `"oversized_image": "error"` and it rejects that image exactly as the Messages API would. That lets you learn, ahead of inference, whether the image fits without a resize.

Counting does not fetch remote content, however. Images supplied by URL or by file ID are rejected by the counting endpoint outright, so a marked image from either source gets its size check only when the Messages request is sent. To preflight one, embed its bytes as base64 in the counting request.